# Worked Example: Running `/competitive-brief`

Anthropic's product-management plugin, part of the knowledge-work-plugins repository, has a slash command named `/competitive-brief` that creates a competitive analysis brief. The plugin installs with two commands:

```
claude plugin marketplace add anthropics/knowledge-work-plugins
claude plugin install product-management@knowledge-work-plugins
```

Its README illustrates the command with this exchange:

```
You: /competitive-brief
Claude: Which competitor(s) or feature area do you want to analyze?
You: Compare our onboarding flow to [competitor A] and [competitor B]
Claude: [Researches competitor onboarding approaches]
Claude: [Generates brief with feature comparison, strengths/weaknesses, and strategic implications]
```

**Scoping.** The user types the command with nothing after it, and the illustrated reply is a question about which competitor(s) or feature area to analyze.

**The request.** The answer names a feature area, the onboarding flow, and two competitors to compare it against.

**Research and output.** In the example, Claude next researches how the two competitors approach onboarding. The brief that follows has three parts: a feature comparison, strengths/weaknesses and strategic implications.

**Context.** For the plugin as a whole, the README recommends connecting project management and communication tools to get the best experience. When those tools are not connected, the user provides context manually.

**Checking the setup.** A user who wants to check which tools are connected, or who meets an unfamiliar placeholder, is directed by the README to the plugin's `CONNECTORS.md` file. The same file lists alternative tools for each connector category.